**Q: All the code execution versions work on every supported model, so I can pair `code_execution_20250825` with `web_fetch_20260209`, right?**

No. Model support and web tool requirements are separate matters. Every model that supports the Claude API's code execution tool does accept all three current versions, but the current web search and web fetch tools (`web_search_20260209`, `web_fetch_20260209` and later) require `code_execution_20260120` or later as their code execution version. That means `code_execution_20260120` or `code_execution_20260521`. If you need code execution only for dynamic filtering, where Claude filters web results before they reach the context window, you can omit the code execution tool, because the API provisions it automatically.